`test-fixtures/corpus/threads/INC-2027.md` is one of the fictional incident threads in the test-fixture corpus of the `anthropics/oncall-kit` GitHub repository. Its heading marks it as invented:

```
# INC-2027 — 2026-06-18 (FICTIONAL — test fixture)
```

The file is written as a chat thread. It opens with `alerts-bot` reporting `runner-capacity` firing on gpu-pool at 11:05. An engineer named Priya Shah then notes crash-looping agents after a node image bump, diagnoses driver 535 against a toolkit expecting 550, pins the driver version in the pool config, and marks the incident resolved at +63m.